**`AutoStop` ties the stop signal to the loop body**

`AutoStop` in Go (Python: `auto_stop`; TypeScript: `autoStop`) is a work poller option for self-hosted Claude Managed Agents (beta). At its default of `true` (Python: `True`), the poller posts a stop signal for a work item once your loop body finishes with it. If the loop only launches a sandbox for the item and moves on, set the option to `param.NewOpt(false)` in Go, `False` in Python or `false` in TypeScript. The worker in that sandbox must then post the stop when the session's work ends.